Interleaved thinking on the Claude API places thinking blocks between tool calls. With blocks in those positions, stripping or dropping them can invalidate a larger part of the prompt cache. The timing of caching in a tool loop matters here too. The conversation history is cached when the request that holds the tool results is sent, and the thinking blocks in that history are cached along with it.